The anthropics/anthropic-sdk-csharp repository is a workspace, meaning one repository that holds several packages, and each of them belongs to Anthropic's C# SDK. It contains seven packages. Anthropic is the core SDK. Five are providers: Anthropic.Bedrock, Anthropic.Foundry, Anthropic.Vertex, Anthropic.Aws and Anthropic.GoogleCloud. The seventh, Anthropic.Mcp, supplies MCP helpers. Every package in the workspace keeps a changelog of its own.